The `customer-care` flow handles order care for shoppers in anthropics/commerce-agents, using `get_orders`, `get_order_status` and `search_policies`. When the commerce-builder plugin's `/add-commerce-flow` command adds it, three behaviors are pinned in the starter eval cases. Order facts follow an order read, checked with `calls_one_of`. Policy answers follow a policy read. No change is claimed that no tool made.